# Questions and answers: the Claude API's Remove User endpoint

Remove User is the Claude API call, `DELETE /v1/organizations/users/{user_id}`, that takes a member out of an organization.

**Can every member be removed, leaving the organization empty?**
No. If the user is the organization's only member, the endpoint responds with HTTP status 400 and the error code `cannot_remove_last_member`. Another member has to be added before this one can be removed.

**Must the request include `anthropic-version`?**
The header is optional for Remove User. When it is sent, its value is a string, as in `anthropic-version: 2026-10-21`.

**Which endpoint-specific codes come with a 403?**
There are two, `api_key_requester_unconfirmed` and `sandbox_egress_restricted`. Both use HTTP status 403, and the one that applies appears as the value of `error.details.error_code` in the response body.

**What does a successful removal return?**
An example 200 response looks like this:

```json
{
  "id": "user_01WxYzAbCdEfGhJkMnPqRsTu",
  "type": "user_deleted",
  "user_id": "user_01WxYzAbCdEfGhJkMnPqRsTu"
}
```

**Why does the same ID appear twice in that response?**
Both `id` and `user_id` hold the ID of the removed user, here `user_01WxYzAbCdEfGhJkMnPqRsTu`. The `id` field is deprecated and always matches `user_id`, which is the field to read. Between them sits `type`, set to `"user_deleted"`.